**I've got an MCP App rendering in Claude. What's the checklist for matching Claude's theme?**

This assumes you have already registered a UI resource and created an `App` instance from `@modelcontextprotocol/ext-apps`. If you haven't, begin with the SDK Quickstart for that package. From there the work has two steps.

First, let the host background show through. That means leaving the body background unpainted, declaring `color-scheme` in your document head, and requesting a borderless frame.

Second, apply the host style variables at runtime. Claude sends a `hostContext` object when your app connects, carrying the theme, CSS custom properties and font rules, and your widget applies them to its document so that colors, borders and typography match the conversation around it.